How often does a Claude API agent pay for text it sent at the very start of its job? If the job takes 40 turns, the answer is 40 times, as the earliest exchange rides along in the history that every later request repeats. The count cannot be lowered by caching, but the price of those repeats can: content already stored is charged at a lower, model-dependent read rate. The feature that reprices repeated history this way is prompt caching.